Farm cooperatives buy a crop-monitoring assistant whose satellite image analysis runs for minutes. Each cooperative reaches Claude through a different cloud, and the vendor wants chat to continue during analysis in every deployment.

The feature to use is async tools on the Messages API, where the application marks a slow call as running and delivers the outcome later. They are offered on the Claude API, Claude Models on Google Cloud (Anthropic managed and Google managed), Microsoft Foundry (hosted on Anthropic and hosted on Azure), Amazon Bedrock, Amazon Bedrock (bedrock-runtime), and Claude Platform on AWS. On bedrock-runtime they work through InvokeModel only, not Converse, and not in AWS GovCloud.

Only select models support them, and the list differs by platform, so the vendor checks each pairing. Claude Fable 5.1, for example, is supported on Amazon Bedrock but not on Microsoft Foundry (hosted on Azure).